# A support call about refused requests, annotated

The app in this call uses Linked billing (Claude Platform OAuth, beta) to charge Claude API usage to each customer's own Claude organization. Its logs show `linked_organization_spend_limit_reached` for the caller.

**Customer:** Your app stopped working. Did we hit our cap?

**Agent:** Possibly, but I can't see your cap or your usage against it. This error has three causes and doesn't name one: your spend cap for our app, your organization's **Monthly spend limit**, or having no credit that can pay. Could you look at each?

**Customer:** The organization limit and credit are fine. The cap is $300, yet our bill is under that.

**Agent:** Do you have a negotiated discount? The cap adds up token costs and web search fees at list prices, before discounts, so it can fill up ahead of your bill.

**Customer:** We do. When does it clear?

**Agent:** At 00:00 UTC on the first day of next month, or earlier if you raise or remove the cap.

**Customer:** How do I raise it?

**Agent:** With the Admin or Billing role, open Linked platforms in the Claude Console, click our app, then **Edit spend cap**. **Remove cap** is reached the same way.

**Customer:** Done, but it still fails.

**Agent:** A cap change needs about a minute. Try again shortly.

*Notes for agents:* an app with no cap of its own shows up for **Set spend cap** rather than an edit, and may be limited by the customer's default. That default is managed under **Default spend cap** with **Set default** or **Edit**.